An escape room chain's developer plans to launch a puzzle-design agent, watch spending for a week, and then put a cap on any session that gets expensive. With Claude Managed Agents (beta), that plan comes too late for sessions that already exist, because a session budget can't be added after the session is created.

It matters here because the agent uses async tools, which let it keep talking while slow tool calls run and which can add runtime and token costs. The `async_tools` setting is fixed at creation too: it can't be changed on a live session.

Both decisions therefore belong in one create request: `async_tools` set to `{"type": "enabled"}`, and the session budget alongside it. The budget's amount is in cents, so "500" means $5. A session created without a budget stays without one.